**Arrivals and departures in Common Room's account-research skill**

The Common Room plugin's `account-research` skill has Claude flag any contact with a recent `jobChangeDate` as a new arrival. Departures need another method, because the skill's Contact query returns only current employees. Claude compares the results with `topContacts`, the Organization's short list of names that can include people who have left, and fetches `currentCompany` for any entry the query did not return. Anyone now at another company has left and is flagged, especially a former champion.